"It has run for twenty years, so isn't it safer to leave it alone?" The owner of a furniture wholesaler puts this question to her IT manager, who has suggested replacing the company's old sales system.

The manager can draw on Anthropic's Code Modernization Playbook, which lists risk reduction among the returns of moving legacy systems to modern technology. The playbook says that modern systems incorporate current security practices and receive regular updates from active vendor and open source communities. In its account, adopting the latest security practices and technologies better protects sensitive data and customer information from increasingly sophisticated cyber threats.

The argument rests on two things: security practices that are current, and updates that keep arriving from communities that are still active. Because the playbook describes threats as growing more sophisticated, it treats both as reasons that modern systems offer better protection.